To examine a code change for security, performance, correctness and maintainability in one structured pass, Anthropic's Engineering plugin provides a dedicated skill named code-review. Those four dimensions form the lens through which the skill has Claude read a change. Its definition is the file `SKILL.md` in the directory `engineering/skills/code-review/` of the GitHub repository anthropics/knowledge-work-plugins.